**Moving off `/v1/organizations/tunnels`**

Code that calls the Admin API endpoints at `/v1/organizations/tunnels` keeps working during a migration window, but those endpoints have a successor. Their replacement in the Claude API is the Tunnels API, where tunnels are listed with `GET /v1/tunnels`. A team that migrates should add `anthropic-beta: mcp-tunnels-2026-06-22` to its requests and know that the successor is a research preview, which can change with no deprecation period.